A technical writer reviewing a Claude Code usage report notices that every finding looks alike: a short number on one side and a single sentence on the other. She wants to know the rule behind that shape.

The session-report skill in Anthropic's anthropics/claude-plugins-official repository gives exact markup, one line per finding:

```html
<div class="take bad"><div class="fig">41.2%</div><div class="txt"><b>cc-monitor</b> consumed 41% of the week across just 3 sessions</div></div>
```

The `.fig` element holds one short number, which may be a percentage, a count, or a multiplier like `12×`. The `.txt` element holds one plain-English sentence that names the project, skill or prompt, and the subject is wrapped in `<b>`. In the example, `41.2%` is the figure and `cc-monitor` is the bolded subject. The skill tells Claude to follow this markup when filling the report's `<!-- AGENT: anomalies -->` block.